**Batch creation failed on a 500 and was never tried again**

*My regular `messages().create()` calls recover from server errors by themselves. But `client.messages().batches().create()` returned the error right away. Is that a bug in the Anthropic Rust SDK?*

It's deliberate. The SDK, which is in beta, gives some create methods a stricter retry rule, and `client.messages().batches().create()` is one of them. The aim is to avoid creating duplicate resources. For these methods, a retry happens in only two cases: the API answered with 429 Too Many Requests, or the SDK couldn't connect.

A 500 is neither, so your call came back without a second attempt. The wider default list, which includes timeouts, 408, 409 and 5xx errors, doesn't apply to these create methods.